On a freshly set-up laptop, a graduate student wants to test how well some sorting prompts perform. He asks what has to be on the machine before anything will run.

The evaluation in the classification guide of Anthropic's claude-cookbooks repository uses Promptfoo, an evaluation tool that calls the model and checks its answers. Using Promptfoo requires node.js and npm installed on the system, so those two come first. The evaluation's README links to npm's guide on downloading and installing them.

After that, he has two ways to get Promptfoo itself: install it using npm, or run it directly using npx. The cookbook takes the second route, so its commands begin with `npx`. Once the required API keys are set, the command run from the `evaluation` directory is:

```
npx promptfoo@latest eval
```